Web search on the Claude API is a tool that the API itself executes. A supported model such as Claude Opus 5.6 reads the prompt and determines when a search is needed. The API then runs the search and supplies the results to the model, and this exchange may repeat several times within one request. When its turn ends, the model delivers a final response that cites its sources.